An engineering lead at a logistics company is drawing up a training plan for four developers who will use Claude on Google Cloud. He needs to know whether a single course spans the ground from first request to agents, or whether he must stitch several together.

The Claude Academy course "Claude with Google Cloud's Vertex AI" is organized into eight topic modules, in this order:

1. Accessing Claude with the API
2. Prompt evaluation
3. Prompt engineering techniques
4. Tool use with Claude
5. Retrieval Augmented Generation
6. Features of Claude
7. Model Context Protocol
8. Agents and workflows

With that outline he can assign the whole course to his two newest hires and point the experienced pair at the later modules, such as Model Context Protocol and Agents and workflows.